**I want to try letting Claude control a computer. Does Anthropic have a starter project, and what's in it?**

Yes. The Anthropic Computer Use Demo lives in the `computer-use-demo` folder of the GitHub repository anthropics/claude-quickstarts, and its purpose is to help developers get started with computer use on Claude. It contains reference implementations of four things:

- build files that create a Docker container with all necessary dependencies
- a computer use agent loop that reaches Claude models through the Claude API, Bedrock or Vertex
- the Anthropic-defined computer use tools
- a streamlit app for interacting with the agent loop

Together they form an environment and a set of tools that Claude can use to control a desktop computer.